Consider a support bot that sends the same long product manual with every Claude API request and drains its Claude Team plan's API credits early. Its monthly bill is driven chiefly by how frequently it runs and by which model it calls. Matching the model to each task reduces the credits consumed. For the manual that is sent again and again, the feature to use is prompt caching.